Sealed Safety Data, Transcripts, and Safety Correspondence are the three data categories that customer-owned storage can hold in the Enterprise Frontier Safeguards (EFS) beta. Customer-owned storage means a bucket in your own cloud account. The first category is prompts, responses, and model reasoning in encrypted form. The second is readable copies of prompts and responses. The third covers Safety Cases, Safety Notices, and your Safety Case Responses.